**Briefing: how Claude for Financial Advisors treats account data**

*Subject:* the parts of the Claude for Financial Advisors plugin, which runs in Claude Cowork, that collect, check and compare a household's account information.

*Where portfolio data comes from.* The portfolio-rebalance-review skill runs a portfolio review for a client or household and uses two kinds of system. The custodian supplies holdings and tax lots. The connected portfolio platform supplies performance, and the platforms named are Orion Connect, Addepar and Envestnet/Tamarac.

*When the data arrives as a document.* The statement-extract component reads a single account statement, export, or screenshot. Its output is a normalized record of the accounts and holdings that it found. A field that cannot be read is marked as such and is not filled in with a guess.

*Checks before calculation.* The holdings-sanity component covers one household's holdings and performance data. It runs seven data-sanity checks, and it runs them before any drift or tax figure is computed from that data. Five of the seven are the temporal, magnitude, aggregation, reconciliation and completeness checks.

*Accounts against the estate plan.* The titling-compare component looks at a different property of the accounts: how they are actually titled and who is named as beneficiary. It sets this, row by row, against what the household's estate plan intends. Two things come back, a comparison table and a set of categorized mismatches.